A lawyer juggling two acquisitions at once wants each deal's notes and outputs kept in their own place. In Anthropic's corporate-legal plugin, the diligence-issue-extraction skill handles this through matter workspaces, set under `## Matter workspaces` in the practice-level CLAUDE.md. For in-house users the default is `Enabled` set to `✗`, and the skill then uses practice-level context with no matter machinery visible. If workspaces are enabled and no matter is active, Claude is told to ask which matter the work is for. The user either says `practice-level` or runs:

```
/corporate-legal:matter-workspace switch <slug>
```

Claude then loads the active matter's `matter.md` for context and overrides, and writes outputs to `~/.claude/plugins/config/claude-for-legal/corporate-legal/matters/<matter-slug>/`. The skill tells it never to read another matter's files unless `Cross-matter context` is `on`.